# Code Review: AI Analysis and Sending in the Bug-Forwarding Handler

**Under review:** the TypeScript handler of `forward_bugs_to_engineering`, an example action template (a one-click operation for the chat interface) in the email-agent demo of anthropics/claude-agent-sdk-demos. The excerpt is shortened.

```typescript
import type { ActionTemplate, ActionContext, ActionResult } from "../types";

export async function handler(
  params: Record<string, any>,
  context: ActionContext
): Promise<ActionResult> {
  const engineeringTeam = "engineering@company.com";
  try {
    // ...email lookup and analysisPrompt...
    const analysis = await context.callAgent<string>({
      prompt: analysisPrompt,
      maxTokens: 1000
    });
    // ...forwardBody is built from analysis and the email...
    await context.sendEmail({
      to: engineeringTeam,
      subject: `[${priority}] Bug Report: ${affectedFeature} - ${email.subject}`,
      body: forwardBody
    });
    // ...
  } catch (error) {
    context.log(`Failed to forward bug report: ${error}`, "error");
    return { success: false, message: `Failed to forward bug report: ${error.message}` };
  }
}
```

**Shape.** The file uses a type-only import from `"../types"` and exports `handler` next to `config: ActionTemplate`. Parameters arrive as `Record<string, any>`, capabilities arrive on the `ActionContext`, and the function resolves to an `ActionResult`.

**Analysis call.** `context.callAgent<string>` receives a prompt and `maxTokens: 1000`. The prompt embeds the report's `from_address`, `subject` and `body_text`. It requests five items in a structured format: reproduction steps, expected behavior, actual behavior, the user's environment (browser, OS, version) and any error messages or screenshots mentioned.

**Recipient.** The address `engineering@company.com` is a constant in the handler rather than a parameter. Anyone reusing the template has to edit that line. `context.sendEmail` takes an object with `to`, `subject` and `body`, and the subject puts the bracketed priority first, then the feature, then the customer's own subject line.

**Error handling.** If `callAgent` or `sendEmail` throws, the catch block logs at the `"error"` level and hands back `success: false` with `error.message` in the text. Callers read the outcome from the result instead of catching an exception. Since the analysis is awaited first, an error there means that no email is sent.